**A likely mix-up when enabling a Skill**

Someone used to giving Claude new abilities by adding entries to `tools` might try the same for PowerPoint generation. The Claude Messages API arranges Agent Skills differently. What goes into `tools` is the code execution tool, which Skills require. The set of Skills available to Claude is stated elsewhere, as a list inside the container settings. These Python SDK arguments show the split:

```python
tools=[{"type": "code_execution_20260521", "name": "code_execution"}],
container={
    "skills": [{"type": "anthropic", "skill_id": "pptx", "version": "latest"}]
},
```

The location for the Skill entry is `container.skills`.